On her personal computer, Mei's custom script supplies the paths that appear after she types `@` in Claude Code. She copied the same configuration to her company machine, where the script never seems to run, and no error message appears.

The setting she uses, `fileSuggestion`, is allowed in any settings file: user, project, local, or managed. Putting it in `~/.claude/settings.json` is therefore valid:

```json
{
  "fileSuggestion": {
    "type": "command",
    "command": "~/.claude/file-suggestion.sh"
  }
}
```

One exception matches her symptom. Under the status line and file suggestion gates, Claude Code either turns the command off or runs only a managed value, meaning one that the organization deploys. In both cases it skips the user's own value without warning. The lack of an error does not show that Mei's command is in use.